A legal-archive search tool has stayed on Claude Fable 5 since launch. It asks thousands of questions against the same cached case files, and the developer notices that rereading those files is a large share of the bill.

Claude Fable 5 (`claude-fable-5`) and Claude Mythos 5 (`claude-mythos-5`, verified organizations only) are earlier releases, still served on the Claude API and selectable by ID. They have the same tier, limits and per-token pricing as Claude Fable 5.1, with one exception: cache reads cost $1 per million tokens (MTok) against $0.25 on Claude Fable 5.1. At 100 million cached tokens read, that is $100 compared with $25.

The tool can keep running unchanged, and a move needs review because Claude Fable 5.1 adds three breaking API changes. For new work, prefer `claude-fable-5-2`, whose cache reads are $0.20/MTok.